**Claude returned the wrong emails or missed some files**

Off-topic or partial results often improve with a narrower request. Tell Claude where and when to look, as in "Find emails from the last week about the Q4 budget," or give a site name or document type, as in "Search the Engineering team site in SharePoint for architecture documents" (SharePoint requires a work or school account). Quoting exact phrases helps matching, and a complicated question is better split into several simple ones. Check too for misspelled names, projects, or technical terms. These adjustments address weak results from the Microsoft 365 connector.